A support-chatbot team labels every evaluation row with the Claude model name from its config file. Their results therefore show which model was requested. Nothing confirms which one actually answered.

The confirmation is in the response. An eval should read the `model` field from the API response, first on a smoke case (a single quick trial to see what comes back), and then assert it on every call in the run.

One kind of difference is acceptable: documented alias-to-snapshot resolution, where the requested alias resolves to a specific model snapshot. Any mismatch beyond that, such as a provider fallback or a capacity reroute, should fail the attempt loudly. The team logs such an attempt in the `errors.jsonl` sidecar file under the failure class for served-model mismatch, and leaves it out of `results.jsonl`, because a score served by the wrong model measures nothing.